`SDKUsageReport.rate_limits.limits` is the list of plan usage rows in the TypeScript Agent SDK's structured `/usage` report, one row per usage meter. The rows are passed on as the server sent them. Which meters apply, along with their scope, labels, severity and order, is the server's choice, so an application should render the rows verbatim. Two empty-looking values mean different things: `[]` says the server reported no meters, and `null` says Claude Code has no rows to report. `SDKUsageReport` is experimental and is exported in Agent SDK v0.3.273 and later.